The php-lsp plugin for Claude Code lists a single supported file extension, `.php`. The plugin comes from Anthropic's `claude-plugins-official` GitHub repository and uses Intelephense, a PHP language server, to give Claude Code code intelligence and diagnostics. Files whose names end in `.php` are the ones that this support covers.